**Design note: two levels of control over Claude's legacy memory**

Claude's legacy memory experience, which a small number of Team and Enterprise organizations still use, builds a memory synthesis: a summary of key insights across a user's chat history. Control over it is divided between the organization and the individual.

*The organization level.* Owners and Primary Owners manage the "Generate memory from chat history" toggle in Organization settings > Capabilities. It is enabled by default, and while it is enabled each user manages their own memory settings.

*The user level.* In Settings > Your Claude (Settings > Capabilities in the older Settings layout), a user can disable memory or past chat search, the feature that lets Claude find earlier conversations when asked, and enable either one again whenever needed.

*Precedence.* The owner's setting overrides the user's. When an owner disables the toggle, Claude stops using and generating memory for everyone, and no user can turn it back on alone. Claude products with their own memory, like Claude Tag and Claude Science, are outside this control.

*Disabling is not deleting.* Existing memory synthesis data survives an organization-level shutoff and continues to appear in data exports. Should an owner re-enable memory, Claude can use that data again. An owner should therefore treat the toggle as a way to stop use and generation of memory, and not as a way to erase it.

*What is recorded.* Audit logging is limited to Enterprise plans. It captures owners enabling or disabling the org-level memory toggles, and standard conversation access logging covers the memory synthesis. Edits that individual users make to their own memory are not logged.